**We call Claude directly through the Claude API today and may add the Anthropic-managed Google Cloud option. Would we lose preserved thinking on any model?**

Coverage is identical on the two. The Claude API and Claude Models on Google Cloud (Anthropic managed) each offer preserved thinking, the feature governing which returned thinking blocks from earlier turns Claude can use, through the Messages API and through Managed Agents.

All nine supported models are included on both: Claude Fable 5.2, Claude Mythos 5.2, Claude Fable 5.1, Claude Mythos 5.1, Claude Opus 5.6, Claude Opus 5.5, Claude Sonnet 5.6, Claude Sonnet 5.5, and Claude Haiku 5.5. Note that the Google managed offering is a separate platform, where preserved thinking is listed for the Messages API only.